Phase 3 of the earnings-analysis skill, found in the earnings-reviewer plugin of Anthropic's financial-services repository, is called Chart Generation and is allotted 1-2 hours. It calls for 8-12 charts that concentrate on quarterly trends and on what is new. The listed subjects are quarterly revenue progression, quarterly EPS (earnings per share) progression, quarterly margin trends, revenue by segment or geography, key operating metrics, a beat/miss summary, estimate revisions and valuation charts.